**Keeping the plugin's documents on brand**

An owner who wants all pages and documents from the Claude for Small Business plugin to share the business's look does not have to restate it each time. The brand look and output preferences are set, can be updated later, and are applied automatically to what the plugin produces. Pasting a link to the business's website is one way to supply the brand. The skill responsible is `brand-style`.